**File name says .docx, `mime_type` says Word, `Content-Type` agrees. Three signals can't all be wrong, can they?**

They can all describe the upload while the bytes are something else. When claude.ai stores a chat document as extracted text, the Compliance API (Claude Enterprise) can still report the uploaded format in the file name, in `mime_type`, and in the download's `Content-Type` header. Inspect the returned bytes to decide what you have, and don't rely on the name or declared type.

The `size_bytes` and `md5` fields work the other way: they describe the stored content. For a document kept as text, they match the text you download and not the file the user picked from disk.